Some properties of an extracted clinical field come from reading the note and others from checking it afterwards. Reading yields `value`, `span` and `location`, plus the optional `presence`, `temporality`, `experiencer`, `null_reason` and `unit`, all emitted by the worker. Checking adds `span_verified` and the result of the field's check, for instance `range_flag` for range or `code`, `code_status` and `display` for terminology. That division is the output contract of clinical-note-extract, a skill in Anthropic's anthropics/healthcare repository.